All outbound traffic at Viktor's manufacturing firm leaves through a corporate egress proxy. He wants to diagnose the VM that serves the firm's Claude Code runners and considers typing the egress URL in front of the diagnostic command.

For a self-hosted Agent Proxy VM behind a corporate egress proxy, that URL should stay off the command line, because it can contain a password. When the unit, the proxy's systemd service file, sets `HTTPS_PROXY` or `NO_PROXY`, Viktor also sets the same values under `env` in the proxy account's `~/.claude/settings.json`, which `claude self-hosted-agent-proxy doctor` reads:

```json
{
  "env": {
    "HTTPS_PROXY": "<same value as the unit>",
    "NO_PROXY": "<same value as the unit>"
  }
}
```

He writes the values in his own terminal and keeps the file readable only by the proxy's account.